A new systems administrator at a transit authority, Luis Ortega, has inherited a ticket to connect Claude Desktop to Claude for Government. The template he was given has a blank where a hostname belongs, and he suspects there is a special server name that nobody wrote down.

There is no separate name to hunt for. Claude Desktop finds Claude for Government through the `bootstrapUrl` setting, and the host in that address is the very domain name the agency already uses to access Claude for Government:

```text
https://<claude-for-government-host>/gateway-api/user/bootstrap
```

Luis can take that domain exactly as it was provided to the agency and put it in place of the placeholder. If he still has doubts about which domain is right, the person to ask is the agency's Anthropic representative.